Skipping the revocation of the old certificate authority (CA) is correct when a Claude Enterprise MCP tunnel's CA has already been revoked. The procedure is still chosen by what you supplied when deploying. A leaked connect token changes the order, because its replacement token is deployed first. Setup token cleanup isn't skipped: have an Owner revoke any setup token the procedure used, and remove the `tunnel-setup` Secret on Helm installs.